`provider_config` is the single required argument of `anthropic_external_key`, the resource in the Anthropic Terraform provider that manages an organization's CMEK external key config. It carries the KMS provider identity and auth coordinates, and it has three optional nested attributes: `aws`, `azure` and `gcp`. Three further top-level arguments are optional: `display_name`, a human-friendly display name; `geo`, the data residency geo; and `user_profile_id`, which binds the key to a user profile.

```terraform
resource "anthropic_external_key" "example_external_key" {
  display_name = "<display_name>"
  provider_config = {
    aws = {
      kms_arn = "arn:aws:kms:us-east-1:111122223333:key/abcd1234-5678-90ab-cdef-000011112222"
    }
  }
}
```